A static-website maintenance agent, built on Claude Opus 4.1, edits HTML files, runs scripts and clicks through pages to check the result. Its interface has a revert button that depends on the file-editing tool's ability to take back a change. The developer is upgrading to Claude Fable 5.2 (`claude-fable-5-2`).

The agent uses three tools: text editor, code execution and computer use. When migrating from Claude Opus 4.1 or earlier, all three should move to their latest versions.

The text editor tool needs two further changes. Its name in the Messages API request should be `str_replace_based_edit_tool`, and any code that uses its `undo_edit` command must be removed, so the revert button can't rely on that command.

For computer use, Claude Fable 5.2 returns a 400 error for `computer_20251124` everywhere except Amazon Bedrock. On those other platforms, declare `computer_toolset_20260801` and update the agent loop for the toolset.